**Worked example: a long Remote Control session on Claude Code 2.1.70**

A developer running Claude Code 2.1.70 wants a session that is easy to recognize in claude.ai/code. Since version 2.1.69, Remote Control has accepted an optional name argument that sets a custom session title visible there. Inside a session the developer types:

```
/remote-control My Project
```

From the shell, the equivalent is:

```bash
claude remote-control --name "My Project"
```

While the connection holds, Remote Control calls `/poll` once per 10 minutes. Before 2.1.70 the interval was 1–2 seconds, and the change cut server load about 300×. If the transport is lost, fast polling wakes immediately, so reconnection is unaffected by the slower rate.

Partway through a task, the developer runs `/rename` while Claude is still processing. In 2.1.70 the command works at that moment, whereas earlier versions queued it silently. The same release reduced prompt input re-renders during turns by about 74%.

The conversation contains several images, and eventually it is compacted, meaning that it is condensed into a summary. Version 2.1.70 preserves images in the summarizer request. This allows the prompt cache to be reused, which makes compaction faster and cheaper.

Later the developer opens the `/resume` picker to return to the work. The entry shows the most recent prompt, a change made in 2.1.69, where the picker previously displayed the first one. Also from 2.1.69, resuming after compaction no longer produces a preamble recap before Claude continues.